The performance-report skill in Anthropic's marketing plugin gives practical guidance on attribution, the assignment of conversion credit to marketing touchpoints. A team with no model in place should start with last-touch attribution, since it is the simplest and most actionable. Comparing first-touch with last-touch shows which channels drive awareness and which drive conversion. Multi-touch attribution is better than single-touch, and any model is better than none. No model is perfect, however, so attribution should be used directionally, not as absolute truth.